# How to generate a session token for the Zoom Video SDK UI Toolkit

An application that uses the Zoom Video SDK UI Toolkit, Zoom's set of ready-made video components for the web, needs a backend endpoint that issues session tokens as JWTs (signed tokens). The endpoint uses the Video SDK Secret, which must never be exposed, so this step belongs on the server. Node.js, Python or any other backend will do. The partner-built Zoom plugin for Claude shows a TypeScript version.

1. Create the route file `api/zoom-token/route.ts` and import `KJUR` from the `jsrsasign` library.
2. Read `sessionName`, `role` and `userName` from the request body.
3. Build the payload. Set `app_key` from `process.env.ZOOM_VIDEO_SDK_KEY`, put the session name in `tpc`, and set `version` to 1. The `iat` field holds the current time in seconds, and `exp` adds 7200 seconds to it, which gives the token two hours.
4. Set `role_type` to 0 for a participant or 1 for a host.
5. Sign the payload with HS256 through `KJUR.jws.JWS.sign`, using `process.env.ZOOM_VIDEO_SDK_SECRET`.
6. Return the result as `{ signature: token }`.

```typescript
// Backend: api/zoom-token/route.ts
import { KJUR } from 'jsrsasign';

export async function POST(request) {
  const { sessionName, role, userName } = await request.json();
  
  const payload = {
    app_key: process.env.ZOOM_VIDEO_SDK_KEY,
    role_type: role, // 0 = participant, 1 = host
    tpc: sessionName,
    version: 1,
    iat: Math.floor(Date.now() / 1000),
    exp: Math.floor(Date.now() / 1000) + 7200 // 2 hours
  };
  
  const token = KJUR.jws.JWS.sign(
    'HS256',
    JSON.stringify({ alg: 'HS256', typ: 'JWT' }),
    JSON.stringify(payload),
    process.env.ZOOM_VIDEO_SDK_SECRET
  );
  
  return Response.json({ signature: token });
}
```